**Why the beta switches aren't under Templates**

An Owner or Primary Owner on a Team or Enterprise plan who manages Claude Data under **Templates** won't control its beta features from that setting. Approving official queries (certified queries) and serving results through one person's connections (live sharing) each have a setting of their own. Enterprise organizations start with the two betas disabled, and Team organizations start with them enabled. To change either one, open Organization settings > Artifacts at claude.ai/admin-settings/artifacts and look under **Data**.